**Acting on a single workspace member in Rust**

A workspace ID and a user ID together identify one member: `/v1/organizations/workspaces/{workspace_id}/members/{user_id}`. Sending `DELETE` to that path takes the member out of the workspace and yields `MemberRemoveResponse`. A `GET` reads the member and a `POST` changes the member, and both of those yield `WorkspaceMember`. The Anthropic Rust SDK methods for these requests are `remove(MemberRemoveParams)`, `retrieve(MemberRetrieveParams)` and `update(MemberUpdateParams)`, reached through `client.organization().workspaces().members()`.

```rust
// MemberRetrieveParams -> WorkspaceMember
client.organization().workspaces().members().retrieve(retrieve_params).await
// MemberRemoveParams -> MemberRemoveResponse
client.organization().workspaces().members().remove(remove_params).await
```